**Showing or hiding Claude's to-do checklist**

Ctrl+T shows or hides the to-do checklist that Claude keeps in Claude Code. Someone looking for background tasks needs a different view, the one under `/tasks`, because Ctrl+T does not open it. In `~/.claude/keybindings.json`, the action behind Ctrl+T is named `app:toggleTodos`, and it belongs to the app-wide `Global` context.